**Self-test: five questions on Claude ticket routing, with answers**

These questions concern a classifier on the Claude API that labels each support ticket with an intent, meaning the category of the customer's request.

**1. Tickets are so varied that one prompt cannot hold enough examples. What can you do?**
Store a dataset of examples in a vector database. For each incoming query, run a similarity search and retrieve the most relevant examples. The effort is worthwhile because examples are the most effective way to improve performance.

**2. What evidence supports that retrieval approach?**
It has been shown to raise accuracy from 71 percent to 93 percent. Anthropic's classification recipe at https://platform.claude.com/cookbook/capabilities-classification-guide describes the method in detail.

**3. Your router gets 93 of 100 test tickets right. Does it meet the example accuracy benchmark?**
No. The example benchmark is 95 percent out of 100 tests. Its companion for cost is a 50 percent average reduction per classification across 100 tests, compared with the routing method in use today. Both are examples of thresholds, not fixed requirements.

**4. In a two-level router with "Technical Issues," "Billing Questions" and "General Inquiries" at the top, how does a ticket reach Refund Requests?**
The top-level classifier assigns "Billing Questions," and the sub-classifier for that category refines the result to Refund Requests. Network Connectivity is reached the same way through "Technical Issues," and Order Status through "General Inquiries."

**5. Which model does Anthropic recommend for such a cascade, and why?**
Haiku, because it is the fastest model and multiple classifiers can increase latency. A Haiku model ID for these requests is `claude-haiku-5-5`.